A helper function in a construction estimating tool subtracts the latest token usage from a running balance, sends the balance to `claude-opus-5-6`, and resends the whole conversation. Estimates now arrive with trades missing, though plenty of allowance seems unspent.

The tool uses task budgets, a Claude API beta (header `task-budgets-2026-03-13`) that gives the model an advisory token countdown for its agentic loop. `task_budget` has three fields: `type`, `total`, and `remaining`. Only `remaining` is optional. It carries the budget remainder over from a prior request and defaults to `total` when omitted.

Lowering `remaining` while also resending full history hands the model an under-reported budget. The countdown drops faster than it should, and the model finishes earlier than the budget allows. For this loop, the fix is omitting the field (Python SDK):

```python
output_config={"task_budget": {"type": "tokens", "total": 64000}}
```